**`prefix_mismatch_behavior` after a downgrade ends**

`prefix_mismatch_behavior` sets how the Claude API treats a `thinking` block whose preceding conversation was edited. It also determines how a masked edit finally appears. An edit sent during a downgrade, to a model that cannot read Claude Fable 5.1 blocks, goes unjudged but remains in the history. On the next Claude Fable 5.1 turn it is an ordinary prefix break: `"error"` mode returns a 400, and `"drop_block"` mode drops the block and reports `prefix_binding_mismatch`.